**`redirectHost` in `inferenceGatewayOidc`**

`redirectHost` is an enum attribute of the Claude Desktop on 3P `inferenceGatewayOidc` object, the deprecated but still working key that defines an external identity provider for gateway sign-in. It sets the host of the sign-in redirect and takes one of two values: `127.0.0.1` or `localhost`. Choose `localhost` only if the redirect URI registered at your identity provider specifies it.

```json
"redirectHost": "localhost"
```